**Understanding a file before changing it**

Claude has to know what a file currently contains before it edits that file. In an agent built with the Claude API, the order of file operations is therefore fixed: Claude reads the contents first, understands them, and makes the modification afterward. This holds for any file and should be followed every time, even though it sounds self-evident. The pattern is known as "reading before writing."